**My company just enabled a connector restriction on our Claude Enterprise workspace. Does that mean I can't link my personal Gmail to my work Claude account anymore?**

You still can. "Restrict verified-domain connectors to your enterprise" works in one direction only. It blocks Claude accounts outside the Enterprise organization, such as a personal Claude account, from connecting supported services with an email address on the company's verified domains. It places no restriction on the reverse case, so people in the Enterprise can still connect services for personal use, a personal Gmail account included, to their Enterprise Claude account.

What you can't do is make a new connection to your verified-domain work Gmail from a personal Claude account.